A backend team lead must roll out two remote MCP servers to everyone using Claude Code: one where people sign in as themselves, and one that expects a key in a header. He was about to paste in his personal key.

The `managedMcpServers` managed setting (v2.1.259 or later) takes an object keyed by server name. Each entry is shaped like an HTTP or SSE server in a project `.mcp.json` file, and `headers` and `oauth` are optional members:

```json
{
  "managedMcpServers": {
    "search": {
      "type": "http",
      "url": "https://search.example.com/mcp"
    },
    "records": {
      "type": "http",
      "url": "https://records.example.com/mcp",
      "headers": {
        "X-Records-Key": "key-issued-for-all-claude-code-users"
      }
    }
  }
}
```

His personal key doesn't belong there. Anyone able to read a machine's managed settings, the user included, can read header values. He should use a credential issued for that entire audience, or omit `headers` so each user signs in with OAuth, as `search` does.